When an administrator asks Claude to create, modify or remove an item in Masnet's Configuración, such as a tag, the request is handled as a proposed change to the company's setup. An Administración (administration) connection is required for this. Within Masnet, the Claude marketplace plugin for Chile's public procurement, the skill meant for these requests is masnet-configuracion.